**First day with Claude Code on an existing repo. What do I run first?**

Run the `/init` command:

```
/init
```

This is the first step when you start using Claude Code on a project. It tells Claude to scan the entire codebase and work out four things: how the project is structured, what it depends on, what coding style it follows, and how its architecture fits together. Claude then writes a summary of what it learned into a file named CLAUDE.md. That file is automatically included as context in your future Claude Code conversations, so the scan keeps paying off after the first session and Claude remembers important details about the project.